Before asking for funding, an orthopedic surgeon wants to know how others have tested implants like the one he is designing, and what regulators have said about them. He does not need a full study plan yet.

Research Only Mode of the clinical-trial-protocol-skill, from Anthropic's anthropics/healthcare repository, fits this need. It runs two steps. Step 0, Initialize Intervention, collects information about the device or drug. Step 1, Research Similar Protocols, finds similar trials, FDA guidance and published protocols. The deliverable is a comprehensive research summary, provided as a formatted .md artifact, which is a markdown document.

To use it, the surgeon invokes the skill, selects "Research Only" from the main menu and describes his implant. After receiving the summary, he has the option to continue with full protocol generation or to exit.